**`run_workflow`: two waves on one thread pool**

`run_workflow` implements the custom Workflow tool in the Claude API orchestration-mode example, written with the Anthropic Python SDK for `claude-opus-5-6`. It opens one `ThreadPoolExecutor` sized by `MAX_CONCURRENT` and maps `run_one` over it twice. The first map runs the subtasks and yields results; the second runs verification prompts and yields one verdict for each result. Because both waves call `run_one`, both go through the same subagent loop and the same journal, a local JSON file of results keyed by each prompt's SHA-256.

```python
with concurrent.futures.ThreadPoolExecutor(max_workers=MAX_CONCURRENT) as pool:
    results = list(pool.map(run_one, subtasks))
    verify_prompts = [
        verify_prompt_for(task, result) for task, result in zip(subtasks, results)
    ]
    verdicts = list(pool.map(run_one, verify_prompts))
```